To separate `fast` inference cost from `standard` inference cost in the Claude API's beta cost report, group by `speed`. To compare spend across `standard`, `priority`, `priority_on_demand`, `flex`, `flex_discount` and `batch` service, group by `service_tier`; code execution and other usage without a tier reads null there. The results appear in `group.speed` and `group.service_tier`, and whichever dimension was not requested in `group_by[]` stays null.

```bash
curl -G https://api.anthropic.com/v1/organizations/analytics/cost \
    -H 'anthropic-version: 2026-10-21' \
    -H 'anthropic-beta: analytics-usage-cost-2026-08-24' \
    -H "Authorization: Bearer $ANTHROPIC_API_KEY" \
    -d 'starting_at=2026-09-01T00:00:00Z' \
    -d 'group_by[]=service_tier' \
    -d 'group_by[]=speed'
```